**The `compaction` block accepts `cache_control`**

The `compaction` block is what on-demand compaction returns on the Claude API (beta, header `compact-2026-09-04`): a text summary and a signature, sent first in `messages` on later requests. It works with prompt caching. Adding `cache_control` to the block places a cache breakpoint after the summary. The block's `content` and `signature` still have to go back exactly as the API returned them.